Requests that never set an effort level run at the model's default, so changing models can change the level they get. Messages API code that depended on the default of Claude Sonnet 5, Claude Sonnet 5.5, or Claude Opus 4.7, 4.8 or 5 ends up at a lower level on Claude Opus 5.6. Code from Claude Sonnet 5.6 sees no difference. The level that Claude Opus 5.6 and Claude Sonnet 5.6 share as their default is `medium`.